**First Claude chatbot in Python: when do I save the streamed reply to `messages`?**

I print the text as it comes in, but I've heard that a reply can be refused midway.

**Answer:** Save it only after you check the stop reason. With the Anthropic Python SDK, print `stream.text_stream`, fetch the finished response with `stream.get_final_message()`, then branch:

```python
client = anthropic.Anthropic()
messages: list[anthropic.types.MessageParam] = [
    {"role": "user", "content": "How do I prevent buffer overflows in C?"}
]

with client.messages.stream(
    model="claude-opus-5-6",
    max_tokens=1024,
    messages=messages,
) as stream:
    for text in stream.text_stream:
        print(text, end="", flush=True)
    response = stream.get_final_message()

if response.stop_reason == "refusal":
    messages.pop()
    print("\n[This response was stopped. Try rephrasing your message.]")
else:
    messages.append({"role": "assistant", "content": response.content})
```

On a refusal, `messages.pop()` drops the declined user turn, which would otherwise keep triggering refusals from the same model. Any other stop reason appends the assistant's content.